**A teammate told me I can put ten buttons on a Zoom Team Chat chatbot card as long as the labels are short. True?**

No. According to the message card reference in the Zoom plugin (anthropics/knowledge-work-plugins repository), one chatbot message holds at most 5 buttons, and the text on each button is capped at 40 characters. These are two separate limits, so short labels don't raise the button count. Buttons go in an `actions` component, like this two-button one:

```javascript
{
  "type": "actions",
  "items": [
    { "text": "View Logs", "value": "view_logs", "style": "Primary" },
    { "text": "Deploy", "value": "deploy", "style": "Default" }
  ]
}
```

The `text` property is the label, and both labels here are well under 40 characters.